Just one domain, callmemcp.com, is contacted by this plugin, according to its own listing in the Claude marketplace. It keeps its files under `~/.aiphone` and operates through background monitors, event-triggered hooks and an MCP server that runs locally. These details describe /call Me, the plugin through which Claude phones or texts its user on iPhone or Android.